For a long time, a support-ticket router has nudged Claude toward JSON with a trick: it writes the opening `{` of Claude's reply itself and lets Claude continue from there. Fields still go missing occasionally, so the team wants the format enforced.

JSON outputs on the Claude API are the fit. The team describes the structure as a JSON schema, sends it in `output_config.format`, and Claude returns JSON that follows the schema in the response's text content block.

The old trick is called message prefilling, meaning the request supplies the start of Claude's response. Prefilling is incompatible with JSON outputs: a request that uses `output_config.format` can't also prefill the reply. When the team adds the schema, it must delete the code that appends the opening brace. The schema then defines the shape, including keys such as the ticket's queue and priority.